**When not to use xlsx-author**

xlsx-author, the workbook-writing skill in the earnings-reviewer plugin of Anthropic's financial-services repository, includes a section titled "When NOT to use". It says that if `mcp__office__excel_*` tools are available, as they are in Cowork plugin mode, those tools should be used instead. The stated reason is that they drive the user's live workbook with review checkpoints. The skill describes itself as "the file-producing fallback for headless runs."